**Watching a run and cutting it short**

Lucía is putting heavy traffic on a staging Model Context Protocol (MCP) server during a team call. She wants to see response times as they develop and to quit if things look bad.

A load test in the MCP Inspector web client gives her both. While it runs, a progress line shows the calls so far and the latest p50 and p99, the 50th and 99th percentile latencies. **Stop** ends the run early.

Once the run is over, the summary appears as tables. One gives an overview of counts and rates, and the latency percentiles are shown for successful and for failed calls. Warm-up, steps, stages and error messages also appear when the run has them. These are the same fields the command line reports, so Lucía's colleagues who use the CLI can read them without translation.